Three things must flow from a catering company's Ruby planner to its agent: new instructions, yes-or-no decisions, and answers from the company's supplier lookup. The developer searches for three separate SDK calls and tries a plain `send` along the way.

For Claude Managed Agents, the Ruby SDK uses a single method for all three: `client.beta.sessions.events.send_`. The trailing underscore avoids shadowing Ruby's `Kernel#send`. Its arguments are the session ID and an `events:` array of hashes, and each hash's `type` says what is being sent:

- `"user.message"` for instructions
- `"user.tool_confirmation"` to allow or deny a paused tool call
- `"user.custom_tool_result"` for the output of a tool the application ran

```ruby
client.beta.sessions.events.send_(
  session.id,
  events: [{
    type: "user.message",
    content: [{type: "text", text: "Plan a lunch for 40 guests"}]
  }]
)
```

Open the event stream before sending a message, because it delivers only later events.